**Finding a contract management plugin for Claude**

People looking for contract management in Claude will find an entry in the Claude marketplace under the tagline "Intelligent, secure contract management by Docusign". Selecting "Add to Claude" on that entry is the way to add it, and the button opens a new tab. The entry is the Docusign plugin, whose address is claude.com/marketplace/plugins/docusign.